**`anthropic.com/role=server` and `deployment/cma-egress` as restart targets**

The label `anthropic.com/role=server` selects the servers in the `cma-server` namespace, and `deployment/cma-egress` is the egress gateway in the `cma` namespace. In self-hosted Claude Managed Agents on Kubernetes, both get restarted after the gateway's certificate authority and gateway key are renewed:

```bash
kubectl -n cma-server rollout restart deployment -l anthropic.com/role=server
kubectl -n cma rollout restart deployment/cma-egress
```

The renewal itself belongs in a period when no session runs.